The `content` array of a user message in `$client->messages->create()` can hold a `document` block and a `text` block side by side. With the Anthropic PHP SDK (0.43.0 or later, no beta header), that pairing is how a request asks `claude-opus-5-6` about a Claude Files API upload: the first block points to the file, and the second gives the instruction. `$file` is the object returned by `$client->files->upload()`.

```php
$message = $client->messages->create(
    model: 'claude-opus-5-6',
    maxTokens: 1024,
    messages: [['role' => 'user', 'content' => [
        ['type' => 'document', 'source' => ['type' => 'file', 'fileID' => $file->id]],
        ['type' => 'text', 'text' => 'Summarize this document.'],
    ]]],
);
```